**Q: Since the agent only uses a skill when it's relevant, is there any downside to attaching every skill we have, just in case?**

Yes, there are two costs in Claude Managed Agents (beta). First, each skill you add takes a modest share of the session's context window, because it adds instructions and metadata that help the model use the skill. Second, mounting more skills increases the time it takes for the session's sandbox to start.

You're right that the agent picks up skills automatically when they are relevant to the task, but both costs come from adding the skills. Attach only the skills that each agent needs for its task. An agent that only handles spreadsheets, for example, can get `xlsx` and go without `pptx`.